**I assumed the project's CLAUDE.md replaces my personal one in Claude Code, and the same for hooks. Is that how it works?**

It isn't. When CLAUDE.md instruction files exist at several levels (personal ones that apply only to you, project ones shared through the repository, and organization ones from your administrators), all of them apply. Hooks, the actions Claude Code runs at lifecycle events, behave the same way: they all apply, with the exception that certain settings disable some hooks.

Because nothing gets replaced, two CLAUDE.md files can contradict each other. In that case Claude may follow either instruction, so keep the files consistent instead of counting on one level to override another.